**What exactly is a Claude Academy "enrollment," and can I get them programmatically?**

*My manager asked me to pull "Claude Academy enrollments" into our internal dashboard. I'm new to this and don't know what that means.*

Claude Academy, at academy.claude.com, is Anthropic's site of courses on using Claude. An enrollment is one member's record in one course, so a person who takes three courses has a separate enrollment for each.

You can get them programmatically. The Admin API has an endpoint that lists your organization's Claude Academy enrollments, which lets your own systems show who took which course and who completed it. Your dashboard can use it as long as your company is a Claude Enterprise organization without HIPAA readiness enabled.